**I've clicked Share about five times now on a Claude Code session and keep getting "This session can't be shared." Is it just a flaky server? Should I wait a bit and retry?**

Retrying won't help. Some Claude Code sessions can't be shared because they may hold content that recipients shouldn't see, and a message such as "This session can't be shared." tells you the server has refused that session. A sixth click gets you no further than the first five.

One known case applies on Enterprise and Team plans: a cloud session that uses uploaded code can't be shared. If that describes yours, start a new session whose repository is on github.com and wasn't uploaded, and share that one.